**Guarding a Bash-enabled subagent in Claude Code**

A subagent in Claude Code is a specialized assistant with its own context window, system prompt and tool access. The `tools` field in its frontmatter grants whole tools, such as Bash. When you need finer control than that, for example to allow Bash while stopping particular commands that run through it, use a `PreToolUse` hook. The hook runs a command that inspects a tool call and can block it from executing.

The database query validator example shows the pattern. It is a subagent named `db-reader` whose only tool is Bash, and its hook rejects commands that contain common SQL write keywords. The hook communicates its verdict through an exit code. Exit code 2 blocks the call, and whatever the script wrote to stderr goes back to Claude. Exit code 0 does not block the call.

The hook is the second line of defense. The first is the system prompt, which describes `db-reader` as a database analyst with read-only access, tells it to answer questions with SELECT queries, and tells it to explain that it has only read access when someone asks it to INSERT, UPDATE, DELETE or modify schema. Because the prompt already asks for refusal, the hook serves as a backstop. If a command with one of the script's keywords is attempted anyway, Claude Code blocks it and the subagent sees this message:

```text
Blocked: Write operations not allowed. Use SELECT queries only.
```

Keyword matching has a limit. The hook lets through any write that does not use a listed keyword, so `db-reader` should connect with a read-only database user.